**My multi-turn chat carries reasoning from earlier turns. How can I manage that from the Python SDK?**

Turn on thinking block clearing, the `clear_thinking_20251015` strategy of the Claude API's context editing beta. It is meant for conversations that hold `thinking` blocks from earlier assistant turns, and it lets you manage both context usage and prompt caching. Supply the beta name and one edit:

```python
response = client.beta.messages.create(
    model="claude-opus-5-6",
    max_tokens=16000,
    messages=[{"role": "user", "content": "Hello"}],
    betas=["context-management-2025-06-27"],
    context_management={
        "edits": [
            {
                "type": "clear_thinking_20251015",
                "keep": {"type": "thinking_turns", "value": 2},
            }
        ]
    },
)
```

With this `keep` setting, the two most recent assistant turns, including the one in progress, retain their thinking blocks.